Two or three rounds of iteration is the normal amount when Claude builds a user interface against a mock, and every round ought to look better than the one before. A round consists of implementing, taking a screenshot, comparing it with the mock and adjusting. For that to happen Claude needs the mock and a means of viewing its output, which can be a browser tool or a screenshot utility connected through MCP. Anthropic's AI-native SDLC playbook (August 21, 2026) gives this guidance as the visual check for UI work.